**Q: A client gave us their Claude API key so that model usage runs under their organization. Can our agent send Messages requests with it from a `limited` sandbox?**

Expect that to stop working. In Claude Managed Agents (beta), a key owned by an organization other than the session's gets 403 from a `limited` cloud sandbox on Messages API, Message Batches API, Models API and similar requests.

The Files API is affected too, with a split in status codes. File upload and download requests return 404, while other Files API requests return 403. These errors reach sandboxes in stages from December 14, 2026, so requests with your client's key may succeed for now. Move them out of the sandbox even while they do.